Unfilled placeholders and unused fields are what to look for in a plugin folder that Claude exports for Anthropic's directory. Claude leaves values such as your name for you to complete, and it may also include fields that aren't part of what the manifest uses. To catch both, unzip the download from your claude.ai or Claude desktop app conversation and read the manifest against the manifest-writing documentation. The file in question is `plugin.json`, found at `.claude-plugin/plugin.json` in the folder.